**Claude's virtual machine and adding marketplaces in Claude Desktop on 3P**

Claude's virtual machine determines where a user of Claude Desktop on third-party (3P) can add a plugin marketplace. On a device that can't run the virtual machine, adding a marketplace is possible only in **Code**. Before Claude Desktop 19.28495.1, the condition is narrower: a user can add a marketplace outside **Code** only on a device that runs tasks in the virtual machine.